**How to spend the 5 minutes after a rejected fallback credit retry**

A refusal on Claude Platform can include a fallback credit token (beta header `fallback-credit-2026-07-01`). The token is redeemable for 5 minutes on a retry to a fallback model. If your first retry appended the refusal's assistant content to continue the partial response and was rejected, work through these steps while time remains.

1. **Find out what rejected it.** Read the first word of the message. `fallback_credit_token:` marks a token error, which is a 400 `invalid_request_error` unless noted otherwise. A 400 with no such prefix came from the fallback model's own validation of your request.

2. **Check for a mismatch.** This message can mean that the content you appended doesn't match or isn't accepted:

   ```text
   fallback_credit_token: request body (including render-shaping fields such as tool_choice/thinking) does not match the original refused request
   ```

   Remove the assistant message, leave the token in place and send again.

3. **Check for an output format.** A request with `output_config.format` can't be continued, and the API says so:

   ```text
   fallback_credit_token: the appended-assistant retry form is not available for requests with output_format set; resend the original request body (without the appended assistant message) to redeem this token.
   ```

   The repair is the same as in step 2: the original body, the token and no assistant message.

4. **Look at successful responses too.** If the new retry goes through and `usage.fallback_credit.status` is `not_applied`, a corrected retry can often still redeem before the 5 minutes end.

5. **Stop when the time is up.** After more than 5 minutes, the response is `fallback_credit_token: has expired; retry without it`. Send the retry with no token.